The helper tools of the CMS Coverage connector for Claude support research on Medicare Part B coverage. `get_contractors` identifies Medicare Administrative Contractors (MACs) by region. `whats_new_national` and `whats_new_local` monitor recent policy changes. `sad_exclusion_list` checks self-administered drug exclusions. They sit alongside the connector's national search tools, local search tools and detail retrieval tools.